**Q: Since it grew out of a coding tool, I assume the Claude Agent SDK is only good for programming tasks. Correct?**

That assumption is mistaken. Anthropic's September 29, 2025 article states that the key design principle behind the Claude Agent SDK is "to give your agents a computer, allowing them to work like humans do." The tools that made Claude effective at coding in Claude Code, namely running bash commands and editing, creating and searching files, also made it effective at non-coding tasks. With them, Anthropic says, Claude can read CSV files, search the web, build visualizations, interpret metrics and do other kinds of digital work. The result is a general-purpose agent equipped with a computer.